**We have a release checklist that I'd like Claude Code to follow, but only when we're actually doing a release. Output style or something else?**

A skill is the better match. In Claude Code, a skill suits instructions for a single kind of task, such as a release checklist or a review procedure. Claude loads the skill in only two situations: when you invoke it, or when the task at hand matches it. The rest of the time it has no influence on unrelated responses.

An output style, by contrast, is a set of instructions for Claude's role, tone, and format that applies to every response in the session. Writing the checklist there would leave it shaping Claude's answers even when you're asking about something that has nothing to do with releasing.